After describing a spreadsheet-checking helper to a model, a finance analyst named Hye-jin has a block of structured text on her screen rather than something her Claude Code plugin can load. She needs to know what she got and what comes next.

She used the AI-assisted generation prompt from the plugin-dev toolkit's agent-development skill. That prompt asks for JSON with three fields, `identifier`, `whenToUse` and `systemPrompt`:

```
{
  "identifier": "agent-name",
  "whenToUse": "Use this agent when... Typical triggers include [...]. See \"When to invoke\" in the agent body.",
  "systemPrompt": "You are..."
}
```

Plugin agents are Markdown files with YAML frontmatter, the block of fields at the top of the file, so the JSON is an intermediate result. The skill says to convert it to the agent file format with frontmatter. The complete generation template is in the skill's `examples/agent-creation-prompt.md`.